Priya, a team lead, has built a one-command add-on for her coding assistant and now wants to see how a larger one, with several kinds of parts, should be put together. A worked model exists in the GitHub repository anthropics/claude-plugins-official. Its plugin-dev plugin contains a skill called plugin-structure, which gives guidance on Claude Code plugin architecture and directory layout. Among that skill's examples is the "Standard Plugin Example", stored in the skill's folder as `examples/standard-plugin.md`. It presents a sample plugin named `code-quality`, described as "A well-structured plugin with commands, agents, and skills." The example suits Priya because it gives the full directory layout and then prints file contents, including the manifest, the `lint` and `test` commands and both agents. She can open it at this path:

```
plugins/plugin-dev/skills/plugin-structure/examples/standard-plugin.md
```